**Can I restyle the "Sign in with Claude" button to match my brand?**

*Our site uses a purple palette and a custom typeface. I'd like the Claude button to blend in. How far can I go?*

You have two choices: how large the button is, and whether it appears in its light or its dark version. The font, the colors, and the proportion between the Claude logo and the words have to stay as Anthropic specifies them, so a purple fill or your own typeface is out.

This rule covers both buttons in Claude Platform OAuth, which is a beta service: the sign-in button and the Linked billing button ("Link your Claude organization"). The two share a single design. Pick whichever of light or dark suits your page, then scale the button to fit beside your other options.